The Billing page of the Claude Console is where a user checks how much Anthropic API credit is available and adds credit if there is none. An API key can be created with no credit at all, but requests fail until credit has been added, so the Billing page is worth visiting before making a first request.